**Annotated prompt library: four snippets for pacing Claude**

Each entry below adjusts either how Claude schedules tool calls or how much it thinks.

**1. More parallelism.** Claude's latest models batch independent calls without being asked: speculative searches during research, several file reads, concurrent bash commands. Their unprompted success rate is high, and this kind of block raises it to roughly 100 percent (excerpt):

```text
<use_parallel_tool_calls>
If you intend to call multiple tools and there are no dependencies between the tool
calls, make all of the independent tool calls in parallel. [...] However, if some tool
calls depend on previous calls to inform dependent values like the parameters, do NOT
call these tools in parallel and instead call them sequentially. Never use placeholders
or guess missing parameters in tool calls.
</use_parallel_tool_calls>
```

Delivery matters on Claude Fable 5.1: in long agent loops, resend the instruction after every round of tool results as a turn-scoped system message.

**2. Less parallelism.** Simultaneous bash commands can bottleneck system performance.

```text
Execute operations sequentially with brief pauses between each step to ensure stability.
```

**3. Better use of tool results.** Reflection after tool use and complex multistep reasoning are where thinking helps most. To steer thinking between tool calls (interleaved thinking), ask Claude to weigh the quality of the results, plan and iterate on what it learned, and then take the best next action.

**4. Less thinking.** A long or intricate system prompt can make Claude think more often than you want.

```text
Thinking adds latency and should only be used when it will meaningfully improve
answer quality - typically for problems that require multistep reasoning. When in
doubt, respond directly.
```

Depending on the model, the `effort` setting may control this better than the prompt does.